**`bill_to: "user_profile"` leaves no payer in the response (Claude API Linked billing beta, Python SDK)**

`bill_to: "user_profile"` inside `billing_policy` bills a request to the customer whose Claude organization is linked to the named user profile. A successful call returns a normal response, and no response states who paid. Record each such request in your own logs when you send it. Requests with `billing_policy` need the beta header shown here:

```python
message = client.beta.messages.create(
    model="claude-opus-5-6",
    max_tokens=1024,
    messages=[{"role": "user", "content": "Hello, Claude"}],
    betas=["user-profiles-billing-2026-10-01"],
    user_profile_id="uprof_01HV9Z",
    billing_policy={"type": "billing_policy", "bill_to": "user_profile"},
)
# Record this request as customer-billed in your own logs.
```